Removing a member's ability to open the Security posture page in claude.ai leaves one thing unaffected, and granting that ability does not affect it either: how the Compliance API answers a call. No member's page access is checked at that point. An exception of a different kind is turning the page off, which makes the Compliance API's Security posture endpoint respond with 404 for the organization until the page is turned on again.